**The retry with dropped thinking failed too**

A request to `claude-opus-5-6` asks the Claude API to drop invalid thinking blocks, yet it is still rejected. The error text tells you where to look:

- An identical "bound to a different conversation" error shows that `prefix_mismatch_behavior: "drop_block"` didn't get through.
- A message that keeps asking for the `thinking-binding-controls-2026-08-01` value in the `anthropic-beta` header shows the beta header was absent when the request arrived. Something in between, such as a proxy or library, may have removed it.
- A different error can mean either that the header was lost or that thinking is off. It ends with `block_binding: Extra inputs are not permitted`.